Once a month, a PHP homeowners-association portal has Claude summarize the board meeting, and that one summary goes out to every resident. The developer is happy with how the portal's other Claude calls behave but wants this particular call to be more stubborn when the network hiccups.

In the Anthropic PHP SDK, the default is two retries, and one call can carry its own count. The `requestOptions:` named argument on `messages->create` accepts a `RequestOptions` object, and `maxRetries` inside it applies to that request alone:

```php
use Anthropic\Messages\Model;
use Anthropic\RequestOptions;

$result = $client->messages->create(
    maxTokens: 1024,
    messages: [['role' => 'user', 'content' => 'Hello, Claude']],
    model: Model::CLAUDE_OPUS_5_6,
    requestOptions: RequestOptions::with(maxRetries: 5),
);
```

This request to Claude Opus 5.6 can be retried up to five times on retryable errors such as timeouts, 429 or 5xx responses. There is no need for a second client.